**Interval-based memory sync and visibility between sessions**

Interval-based sync is how self-hosted Claude Managed Agents sessions exchange changes with a memory store: the SDK worker (`EnvironmentWorker` in Python, TypeScript or Go) reconciles a local working copy periodically. As a result, a change written by one self-hosted session becomes visible to another running session only after both sessions have synced, which typically takes well under a minute. Cloud sessions, by comparison, see each other's changes almost immediately.